Anyone searching the Claude marketplace for the official agent skills and MCP server for Runpod will find both under a single plugin. That entry is marked as Anthropic verified, and its description opens with the words "Official Runpod agent skills and MCP server". The plugin's name is simply Runpod.